A key created in claude.ai, meaning an Enterprise Admin API key from the API settings page, is valid for your own organization and no other. Creating one that spans all organizations under a parent organization has two requirements: the parent is enrolled in Centralized Management, and it includes a Claude Enterprise organization. If either is unmet, create a separate key in each organization.